**Reference sheet: tools of the Guru MCP Server for Claude**

The Guru MCP Server is the connection between Claude and a company's knowledge in Guru. Its Claude marketplace listing names six tools:

```
answer_generation
create_draft
search_documents
update_card
list_knowledge_agents
get_card_by_id
```

The identifiers are written in lowercase with underscores. Two of them contain the word "card" (`update_card` and `get_card_by_id`), one refers to knowledge agents (`list_knowledge_agents`), one to documents (`search_documents`), one to drafts (`create_draft`) and one to answers (`answer_generation`).

Alongside the tool list, Guru makes two claims about the quality of what Claude returns through the server.

First, on verification: Guru states that the server has "built-in verification and lineage." It says these features make it easy for Claude to deliver answers a company can trust across every workflow.

Second, on context: Guru says the server gives Claude access to the governed context that the company's own teams already work from. In Guru's account, this ensures that responses are consistent, carry citations and can be explained.

Both points are the vendor's claims as stated in its listing, while the six tool names are the interface the listing documents.